The `latency-optimize` workflow in the claude-api skill is meant for Claude API applications whose constraint is response time rather than spend. It is the sibling of `cost-optimize`, the skill's holistic cost pass. The choice between them follows the constraint: `cost-optimize` applies when the bill is the concern, and `latency-optimize` is used in its place when speed is the concern.